**Skills provided by Superpowers**

The Superpowers plugin for Claude Code supplies a set of composable skills. According to its Claude marketplace listing, they cover five kinds of work:

- test-driven development (TDD)
- systematic debugging
- brainstorming
- subagent-driven development, which has code review built in
- the authoring of new skills

The last item means that the library includes a way to create further skills.